**Q: Is the `description` on a Claude Managed Agents memory store just a label for humans? I was going to put "test" in there.**

Write a real one, because the agent sees it. The description is passed to the agent to explain what the store contains. You create a memory store (beta) with a `name` and a `description`, spelled `Name` and `Description` in C# and Go. With the Python SDK:

```python
store = client.beta.memory_stores.create(
    name="User Preferences",
    description="Per-user preferences and project context.",
)
print(store.id)  # memstore_01Hx...
```

Hold on to the returned `id` (`ID` in C# and Go), which has the form `memstore_...`. It is the value you pass when you attach the store to a session.